Hannah works at a company where everyone signs in through single sign-on. Her first attempt at an automated bug fix fails on authentication, and she has already signed in twice more without any change.

In the Sentry autofix quickstart (anthropics/claude-quickstarts), `mcp_authentication_failed_error` on the first fix, or `sentry-login` printing `validation status invalid`, has two causes. The credential URL may not match the one in `agent.yaml`, which matters because the platform matches credentials to MCP servers by URL. Otherwise, the Sentry organization rejects the user-bound MCP OAuth token, through SSO enforcement or a similar policy.

Hannah should check first that the URLs match. If they do, signing in again will not help, and the quickstart points to "Known limitations" in its README.